Async tools are not the right fit for every project on Claude Platform. The Claude Managed Agents version of this beta feature, which lets an agent continue while tool calls run, has two cases where something else serves better. When every tool call the agent makes is short, a session without async tools is simpler. When you run the tool loop yourself, the version to use is async tools on the Messages API.